Every Friday, Omar, a customer support lead, asks Claude to turn raw ticket notes into a summary with the same structure. He keeps the long prompt in a text file and copies it in each week, but he does not want that structure in his other chats.

Skills are the Claude feature built for this. A skill adds specific behaviors or capabilities to conversations with Claude. Skills can customize how Claude communicates, apply specialized expertise, or define repeatable behaviors that the user activates on demand.

The last of these matches Omar's routine: the weekly summary becomes a repeatable behavior he calls up when he needs it. Instructions for Claude, the account-wide setting, would be a poorer fit, because text added there is applied to all of his conversations.